Lower prices and more recent knowledge are available with the same 1M context, 128K output limit, always-on adaptive thinking, and `high` default effort that Claude Mythos 5 has. Claude Mythos 5 charges $10 input and $50 output per million tokens and has a January 2026 knowledge cutoff. The model priced at $8 input and $40 output, with a June 2026 cutoff, is Claude Fable 5.2.